**Muting, device choice and noise suppression in the Zoom Video SDK for Web**

Audio begins with `startAudio(options?)` and ends with `stopAudio()`. Muting is handled by `muteAudio(userId?)` and `unmuteAudio(userId?)`, or for everyone by `muteAllAudio()` and `unmuteAllAudio()`, and `isAudioMuted(userId?)` reports the state. Devices are listed by `getMicList()` and `getSpeakerList()`, identified by `getActiveMicrophone()` and `getActiveSpeaker()`, and changed by `switchMicrophone(micId)` and `switchSpeaker(speakerId)`. Background noise is addressed by `enableBackgroundNoiseSuppression(enable)`. The Zoom plugin's navigation guide files this whole set under the audio functions of `Stream`.

```js
const stream = client.getMediaStream(); // client is the VideoClient singleton
stream.startAudio();
if (!stream.isAudioMuted()) {
  stream.muteAudio();
}
```